**`error.details.current_names`**

`error.details.current_names` is a field in the `repository_renamed` error that the Claude Tag API (beta, Claude Enterprise organizations only) returns when a Bundle repository update contains a former repository name. It maps each former name to the current one. For a repository renamed from `acme/api` to `acme/api-v1`, it maps `acme/api` to `acme/api-v1`. Update your list with the current names and send the request again.